The Sessions Resources API is a part of the Claude API beta that manages the resources belonging to a session. It consists of five endpoints, all located under the base path `/v1/sessions/{session_id}/resources`. Their names are Add Session Resource, List Session Resources, Get Session Resource, Update Session Resource and Delete Session Resource. The `{session_id}` placeholder in the path identifies the session whose resources are being handled.

```
/v1/sessions/{session_id}/resources
```